Code that tracks tokens only through top-level `usage.input_tokens` and `usage.output_tokens` misses part of a request handled by server-side fallback, the Claude API beta for retrying refusals on another model. Those counts cover just the attempt whose message came back, and they never sum across models. To see what every model consumed, including one that declined, read the per-attempt array named `usage.iterations`.